A subagent thread stuck waiting on a tool call does not need to be interrupted before a client puts it away in Claude Managed Agents (beta). Its state, `requires_action`, is treated as idle, and idleness is the precondition for the operation. The interrupt-first step applies to running threads alone. Apart from threads in an open dynamic workflow run, any idle thread of a multiagent session is ready for the archive operation.